`/v1/messages`, the Messages API endpoint, is the applicable endpoint for strict tool use, and the feature is available there on every Claude model. Setting `strict` on a tool makes Claude's inputs follow that tool's JSON Schema. With the Python SDK, the request goes through `client.messages.create`:

```python
client = anthropic.Anthropic()

response = client.messages.create(
    model="claude-opus-5-6",
    max_tokens=1024,
    messages=[{"role": "user", "content": "Search for flights to Tokyo"}],
    tools=[
        {
            "name": "search_flights",
            "strict": True,
            "input_schema": {
                "type": "object",
                "properties": {"destination": {"type": "string"}},
                "required": ["destination"],
                "additionalProperties": False,
            },
        }
    ],
)
```